**Grouping by product works fine for connectors, so I assumed every analytics endpoint takes it. Why is my request to `/apps/chat/projects` rejected?**

That assumption doesn't hold for this endpoint. In the Claude API's organization analytics, `/apps/chat/projects` does not support the product dimension at all. A `product` entry in `group_by[]` is rejected there, and so is a `product` entry in `filter[]`. Remove either form from the query, for example `group_by[]=product` or `filter[]=product:chat`.

Get Connector Usage (`GET /v1/organizations/analytics/connectors`) behaves differently, since it lists `product` as a supported dimension for both grouping and filtering. If your code builds queries for several analytics endpoints from one shared template, make the product parameters conditional so that they are never sent to `/apps/chat/projects`.